Reasoning requests are a pitfall in a ticket classification prompt for the Claude API. Some Claude models might decline a prompt that tells them to write out their reasoning. Anthropic's example routing prompt avoids the problem by asking for something different ahead of the label: a one-sentence summary of the customer's request. The caution does not rule out every account of a decision, since the prompt can still ask Claude for a short explanation of the classification.